# Two records that need setup: the Office Telemetry Log and the OpenTelemetry collector

An admin investigating a crash or hang in a Claude for M365 session works through a fixed sequence of evidence. It starts with the user's report and transcript, moves through three Windows records (Reliability Monitor, Event Viewer, then Windows Error Reporting files), and ends with the Office Telemetry Log and the OpenTelemetry collector. The last two depend on something an admin has configured.

## The Office Telemetry Log

Claude for M365 runs as an Office add-in, and this log can list add-in CPU events and add-in runtime error events. It is off until the `EnableLogging` policy is turned on, and it records events only from that point. A hang that occurred before the policy was enabled leaves no entry there. With the policy on, the log is found in this folder:

```text
%LOCALAPPDATA%\Microsoft\Office\16.0\Telemetry
```

The log should not be confused with the Office Telemetry Dashboard. Microsoft has ended support for the dashboard but keeps the log, which remains usable for add-in investigations. Like the Windows records, the log exists on Windows only.

## The OpenTelemetry collector

A custom OpenTelemetry collector configured for Claude for M365 gives a view from Claude's side. It can hold traces of what Claude did in each turn, and those traces include steps that failed. The admin searches the collector for traces at the time of the problem.